A freelance web designer, Aiden, opens a terminal that lands in his home folder and runs `claude rc` to start Claude Code's Remote Control. It refuses with `Error: Workspace not trusted.` He runs `claude` there, accepts the trust dialog, tries again, and gets the same refusal.

That loop can't end in the home folder. For security, the workspace trust dialog never saves trust for the home directory, so accepting it there can't satisfy the check. The error itself says:

```text
Error: Workspace not trusted. /Users/you is your home directory, and for security home-directory trust is never saved, so running `claude` here first won't help.
```

Aiden should change to a project directory, run `claude` there once to accept the trust dialog, and start Remote Control from that project directory with `claude rc`.